**My request handler calls `agents().create()` each time a user sends a job. Is that the intended pattern?**

*I treated the agent as a throwaway config object, like request options. A colleague says I've misunderstood Managed Agents. We use the Rust SDK.*

Your colleague is right. An agent in Managed Agents is persistent: you create it once, and from then on you refer to it by its ID. Move `client.beta().agents().create(params)` out of the handler and into setup, then store the `id` it returns. The handler passes that stored ID when it starts a session:

```rust
let params = SessionCreateParams::builder()
    .agent(&agent_id)
    .environment_id(&environment_id)
    .build();
let session = client.beta().sessions().create(params).await?;
```

`SessionCreateParams` comes from `anthropic::types::beta::sessions`, and these methods are in beta.